The create-operations rate limit in Claude Managed Agents (beta) allows an organization 300 requests per minute (RPM) for creating Agents, Sessions or Vaults. It covers calls such as `client.beta.agents.create`, `client.beta.sessions.create` and `client.beta.vaults.create` in the Python and TypeScript SDKs. All other operations on those three resources belong to a second group whose limit is twice as high, 600 RPM. Both figures are scoped to the organization.